**Effort estimate: bringing a Managed Agents application to Claude Models on Google Cloud (Anthropic managed)**

The application is written in TypeScript and runs today on the first-party Claude API. It uses uploaded files, skills, Managed Agents with self-hosted workers, and one beta that is limited to selected organizations. The target is the Anthropic-operated Claude API reached through a Google Cloud project.

**Small: the client.** Managed Agents works through the platform's own SDK client, which is in beta:

```typescript
import { AnthropicGoogleCloud } from "@anthropic-ai/google-cloud-sdk";

const client = new AnthropicGoogleCloud();
```

**Medium: rebuilding organization state.** First-time setup produces a new Anthropic organization with no tie to the one the company has now. Workspaces and Console settings start fresh. Files, skills, batches and Managed Agents resources stay behind in the old organization, so the estimate includes recreating whichever of them the application depends on.

**Large: workers.** Self-hosted workers have to be written by the team. The pre-built workers don't apply on this platform, the steps for environment keys don't either, and the CLI command `ant beta:worker` is unsupported.

**Possible blockers.**

- MCP tunnels are unavailable. Any agent that relies on one needs a different design.
- The restricted beta is usable only if the new organization has the same access as the old one. Code that depends on it should wait until that is confirmed.
- A Zero Data Retention arrangement, where a company has one, does not extend to the new organization.